**Q: Claude Code says it refused two skill names, but they all look fine to me in my editor. How do I tell which ones it means?**

Launch Claude Code from your shell with the debug flag:

```text
claude --debug
```

Then search the debug log for `[names]`. Every name counted in the "skill or command name refused" notice gets one line there, so a count of two gives you two lines.

A name can look normal and still contain a hidden character, which is one of the things Claude Code refuses. The log line helps with this by spelling out some hidden characters as codes. A zero-width space, for example, appears as `\u{200B}`, which shows you where in the name it sits.